Spark, the Claude marketplace plugin for email, lets Claude compose new emails, replies and forwards, with attachments or from saved templates. These drafts can be sent now, scheduled for later or shared with teammates for review. Two permissions apply: drafting works only where the user has enabled write access, and sending drafts works only where the user has enabled send access.